**Telling whether a Claude Code session's process is alive, and how to resume it**

An entry in the output of `claude agents --json` (agent view, research preview) reports a process ID and a `busy`, `waiting` or `idle` value only as long as the process lives. Those values are in `pid` and `status`, so a script must handle their absence.

To resume a Claude Code conversation with `claude --resume`, use the full UUID, found in `sessionId` when it is set. A label appears in `name` when one is set, and for unnamed interactive sessions Claude Code picks that label itself.